# A pairing session: why `respx` ignored calls from the Anthropic Python SDK

**Dana:** My `respx` mocks are defined, but calls made through the Anthropic Python SDK never hit them.

**Omar:** `respx` works by patching the `httpx` package. The SDK sends its requests with `httpx2`, which is an API-compatible fork, so by default the patch doesn't see them. `pytest-httpx`, Sentry's `httpx` integration and OpenTelemetry's `HTTPXClientInstrumentor` share that blind spot.

**Dana:** Could I build a client with plain `httpx` and hand it over as `http_client`?

**Omar:** No. That argument does take a custom client, for things such as proxies and transports, but it has to be an `httpx2` one. A client from the `httpx` package raises a `TypeError`.

**Dana:** Then how do the tools get to see the traffic?

**Omar:** Call `httpx2.alias_httpx()` one time at startup. After that, `import httpx` resolves to `httpx2` throughout the process. It must run before anything has imported `httpx`.

**Dana:** I'll put it at the top of `conftest.py`.

**Omar:** That's too late for `respx` and `pytest-httpx`. Their plugins import `httpx` before `conftest.py` runs. Write a small module of your own instead. We can name it `alias_first.py`:

```python
import httpx2

httpx2.alias_httpx()
```

**Dana:** What makes it load early enough?

**Omar:** The `-p` option. The pattern is `python -m pytest -p <module>`, which loads that module first, so here it becomes:

```bash
python -m pytest -p alias_first
```